**Q: I'm new to this and staring at an empty playbook file for Anthropic's legal plugin. What is supposed to go in it?**

A: The README of the Legal Productivity Plugin (anthropics/knowledge-work-plugins) gives an example `legal.local.md` to use as a template. Its headings are:

```markdown
# Legal Playbook Configuration

## Contract Review Positions
### Limitation of Liability
### Indemnification
### IP Ownership
### Data Protection
### Term and Termination
### Governing Law

## NDA Defaults

## Response Templates
```

Contract Review Positions covers those six clause types. NDA Defaults sets the baseline terms for non-disclosure agreements. Response Templates is where you configure paths to your template files or define inline templates for common inquiries. The example values reflect U.S. legal positions and must be customized under other legal systems.